Two models are being trialed in a dog-walking marketplace, where Claude edits the text files that hold notification wording. The developer subtracts one fixed number from both models' input counts to remove the file-editing overhead, and the comparison comes out skewed.

One number cannot serve both. The text editor tool, which gives Claude commands to view and change files through the Messages API, needs additional input tokens, and the amount for the same version, `text_editor_20250728`, depends on the model. Claude 4.6 and earlier models need 745 additional input tokens. Claude 4.7 and later models need 974, as does Claude Mythos Preview. The gap is 229 tokens. A Python lookup for the two trial models fixes the subtraction:

```python
# Additional input tokens for text_editor_20250728
EDITOR_OVERHEAD = {
    "claude-sonnet-4-6": 745,
    "claude-opus-4-8": 974,
}
```